**Instructing Claude Tag on untagged replies**

Claude Tag takes guidance on untagged replies, those sent without an @-mention, from an instruction posted in the channel. The instruction names the messages that deserve a reply and the ones to stay out of:

```
@Claude remember for this channel: when someone posts an account name or asks about an open item, reply even if nobody tagged you. Stay out of scheduling and social chatter.
```

Claude saves this line to the channel's notes and weighs it when it decides whether to reply.